**On-call log: access-denied entries after adding a Claude CMEK key**

**14:05** Noticed eight access-denied errors in CloudTrail involving the AWS KMS key created today for customer-managed encryption keys (CMEK). CMEK is the feature that lets Claude Platform or Claude Enterprise use a key from our AWS account.

**14:12** Asked Wen how the key was made. She used the AWS CLI, with the policy saved as `key-policy.json` and `<REGION>` set to the key's region:

```bash
aws kms create-key \
  --region <REGION> \
  --description "Anthropic CMEK" \
  --key-usage ENCRYPT_DECRYPT \
  --policy file://key-policy.json
```

She then copied `KeyMetadata.Arn` from the output and gave that ARN to Idris, who added the key in Claude.

**14:20** Idris says the key has been checked in Claude twice. One check writes four access-denied errors to CloudTrail, and they are expected. Two checks account for all eight entries.

**14:26** Wen asked whether the console would have avoided the noise. It would not, since the errors come from checking the key in Claude. The console route is the Create key wizard, which goes in this order: Configure key, Add labels, Define key administrative permissions, Define key usage permissions, Edit key policy, Review. On Configure key one selects Symmetric and Encrypt and decrypt, plus key material origin KMS and Single-Region key under Advanced options. Add labels takes an alias such as `anthropic-cmek`.

**14:31** Closed with no action on the key. Opened a ticket to filter these expected errors out.